The Clay interactive connector supports company and contact research within a Claude conversation. Anthropic listed it on January 26, 2026 among the tools that appear in the chat through MCP Apps. Users can research companies, find contacts with email and phone info, and pull data such as company size and funding. They can then draft personalized outreach directly in the conversation.